**`availableModels` set in Organization settings > Claude Code > Managed settings**

An `availableModels` list entered in Organization settings > Claude Code > Managed settings also applies to Claude Code cloud sessions. This differs from a `managed-settings.json` file, which covers only sessions running on the device that has it. The list entered in Organization settings does not apply to Cowork or the unified Claude experience. A Claude Enterprise organization controls the models available in those two from Organization settings > Models.